**Only one event to send. Still need the array?**

*I expected `events.send(session.id, myEvent)` to work in the Claude Managed Agents TypeScript SDK. What's the real argument list?*

`client.beta.sessions.events.send` takes the session ID first and an object of the form `{ events: [...] }` second. The wrapper stays even when you have one event, so a lone tool confirmation becomes a one-element array:

```typescript
await client.beta.sessions.events.send(session.id, {
  events: [
    { type: "user.tool_confirmation", tool_use_id: event.id, result: "allow" }
  ]
});
```

A single `user.custom_tool_result`, the event that returns a custom tool's output, is wrapped the same way, and so is a `user.message`. The session ID is the positional first argument, and each event's `type` field tells the session what kind of event it is.